**I'm filtering the Activity Feed for `decision` equal to `denied` on connector requests and getting nothing. What's the right value?**

Use `dismissed`. The word `denied` is a request status in the Admin API's Connectors API (beta for Claude Enterprise, unavailable with HIPAA readiness enabled), while the Compliance API's Activity Feed uses another vocabulary. The activity is `admin_connector_request_resolved`, and it's recorded in these cases:

- A key approves a request, and `decision` is `approved`.
- A key or an owner denies a request, and `decision` is `dismissed`.

The `resolved_count` field tells you how many waiting members the decision answered. Setting a request block is also recorded as `dismissed`, so that filter catches blocks as well as denials.